**Q: Three of my four Canva designs came out fine. Why wouldn't Claude just show me those with the broken one left in?**

The gotchas file for the social-content-engine skill, part of Anthropic's small-business plugin, warns against presenting a partial carousel. An owner who sees three real designs and one "Show Image" gray rectangle loses trust in the rest of the carousel, even though those designs are fine. The file's bad example looks like this:

```
Week 1 designs are ready:
[Option A — real preview]
[Option B — real preview]
[Option C — real preview]
[Option D — Show Image placeholder]
Which one should I use?
```

Claude is told instead to regenerate the broken design and to present the batch once all four have permanent, verified previews.